Column headers separate the exports of two Beckman Coulter cell counting instruments. "Sample", "Total cells/ml" and "Viable cells/ml" point to the Vi-CELL XR, which has multiple supported export formats. "Sample ID", "Viable cells (x10^6 cells/mL)" and "Viability (%)", in a CSV whose columns follow a specific order, point to the Vi-CELL BLU. These are auto-detection patterns with which the instrument-data-to-allotrope skill, from Anthropic's Bio-Research plugin, tries to work out the instrument type from file contents.